Ibrahim contributes to a Model Context Protocol (MCP) working group and finds the group's chat noisy. He would like a closed room for himself and three colleagues to plan everyday features. He has also noticed a channel where he can read messages but not post.

Both situations come down to how the MCP Contributor Discord is set up. Channels are public by default, and some maintainer decision channels are read-only, which would account for the one he can't post in.

Private channels are restricted to designated maintainers and Community Moderators. They exist only for security incidents (CVEs and protocol vulnerabilities), people and Code of Conduct matters, and coordination that needs an immediate or focused response from a limited audience. Routine feature planning does not qualify, so Ibrahim's group keeps working in its public `#<name>-wg` channel.